**Q: If I edit the agent file in the claude-quickstarts self-hosted Docker demo and re-run `ant apply`, I get an update to the existing agent and not a duplicate, correct? Also, should `claude-lock.json` go in git?**

Correct. After you edit `agents/sandbox-demo.md`, running `ant apply` again publishes a new version of the same agent. That works because `claude-lock.json`, the lockfile written by the first apply, remembers which resources the files became.

Whether to commit it depends on the repository. The claude-quickstarts repository ignores `claude-lock.json`, since every reader creates their own resources. For a project of your own, the Docker demo's README advises committing the file.